**Writing a mock server that imitates Claude's OpenAI-compatible responses**

*I'm building fixtures so our tests run offline. They copy an OpenAI response, headers included. Which headers should I strip so the mock resembles what the Claude API sends to an OpenAI SDK client?*

Remove four. Anthropic's OpenAI SDK compatibility layer, which lets an official OpenAI SDK call Claude models, does not return `openai-version`, `openai-processing-ms`, `x-ratelimit-limit-requests` or `x-ratelimit-limit-tokens`.

Two of them have counterparts that your mock should add: the request limit arrives in `x-ratelimit-requests`, and the token limit arrives in `x-ratelimit-tokens`. This matters only for code that reads or sets HTTP headers directly. The layer itself is meant mainly for testing and comparing model capabilities, and it is not considered production-ready for most use cases.